**I just turned on the Benevity connector in Claude. Do I have to know a charity's name before I can look it up? I mostly have a vague idea of what I care about.**

No name is needed. The Benevity connector, which links Claude to Benevity's database of verified nonprofit organizations, lets Claude search by cause, by location, or by keyword. You can start from an issue that matters to you, a place, or a word that describes the work. Keyword search covers local organizations and international ones alike. A request such as "Find nonprofits working on ocean conservation in the Pacific Northwest" combines a cause with a location. The connector is open to users on paid Claude plans: Pro, Max, Ultra, Team, or Enterprise.